"Get us on Mythos" is the only line in a ticket assigned to a backend engineer at a startup that makes a phishing-simulation trainer. She expects to swap one model name for another and close the ticket.

Access comes first. Claude Mythos 5.1 is open only to organizations that have been verified through one of Anthropic's verification programs, and the Cyber Verification Program is one example. Her company requests access by applying to whichever program covers what its product does.

She should also tell the ticket's author what the name means. Claude Mythos 5.1 and Claude Fable 5.1 are one model, and their specifications and pricing are identical. Claude Mythos 5.1 is Claude Fable 5.1 for verified organizations.